Nadia maintains a repository that a partner team contributes to through forks. On one long-running contribution she commented `@claude review always`, expecting fresh feedback whenever the partner pushed. Several commits later, no new review has appeared.

In Code Review, Claude's managed review service for GitHub pull requests, `@claude review always` normally starts a review and subscribes the pull request to push-triggered reviews. Forks are an exception. On a pull request from a fork, `@claude review` has to be commented for each review wanted, even after `@claude review always`.

So whenever the partner's work is ready for another look, Nadia posts a new top-level comment:

```text
@claude review
```

She needs write access to the base repository. The check run's **Re-run** button is no substitute, since it works only on pull requests from a branch in the same repository.